**Skills versus subagents in the Claude Agent SDK**

Agent Skills, the `SKILL.md` packages that extend Claude with specialized capabilities, cannot be registered through code in the Claude Agent SDK, because the SDK offers no programmatic API for it. You create them as files on disk. Subagents work differently: those can be defined in the `agents` option. A skill has to exist as a file, for example `.claude/skills/<name>/SKILL.md`.